**Division of responsibility: what Enterprise Frontier Safeguards hands to your organization**

Enterprise Frontier Safeguards (EFS), available in beta on Claude Platform, moves several duties to the customer. The table sorts them for an Organization Admin who is assigning owners.

| Area | Your organization | Anthropic or the Claude Console |
| --- | --- | --- |
| Storage | Supplies a bucket on Amazon S3 or Google Cloud Storage, which is mandatory | Lets workspaces use the bucket once **Test setup** passes |
| Encryption | May bring a customer-managed key | Uses an Anthropic-managed key when none is attached |
| Review | Reviews the Safety Cases that Anthropic sends | Turns Anthropic Human Review off for the workspace when you save |
| Protected health information (PHI) | Keeps any workspace that handles PHI off EFS | Shows a required PHI checkbox to some organizations |

The storage owner adds the bucket on the Claude Console's Data retention page with **Organization** selected at the top.

The key owner, if you appoint one, creates the key in your own key management service and registers it under **Encryption keys** in that same view. It can then be chosen under a workspace's **Encryption key** setting. That person should know three consequences: attaching the key is permanent, some features turn off, and a workspace already serving traffic can wait up to a day after saving before the key takes effect.

Review needs a named owner, since Anthropic Human Review is always off with EFS.

The PHI checkbox applies to organizations that already have EFS access and have both a Legacy Zero Data Retention (ZDR) arrangement and a Business Associate Agreement (BAA) with Anthropic. They see it on every workspace where EFS is turned on.